**Q: I'd heard Claude's hidden text watermark survives anything you do to the text. If a draft from Claude gets rewritten or translated into Spanish, is it still detectable?**

It might not be. Supported Claude models weave an imperceptible watermark into the text they generate, so the watermark travels with copied and pasted text and may persist through some editing. It has limits, though. Once the text has been heavily edited, paraphrased, translated, or mixed into other writing, it may no longer carry a detectable mark. A Claude draft that someone reworked into Spanish, or spliced into a longer human-written report, could come back with no mark found. That outcome doesn't mean that Claude had no part in it.